An implied price per share, shown next to the current stock price and an implied upside/(downside), is where the valuation summary of a discounted cash flow (DCF) sheet ends. Above those lines sit shares outstanding and equity value, the latter being enterprise value less net debt. Enterprise value in turn is built from two items: the summed present values of the projected free cash flows and the present value of the terminal value. Anthropic's dcf-model skill, in the financial-services repository, sets out the summary in this form.